**Q: The two tuning recipes I know for Claude API cost are "lock the model, then adjust effort" and "test every combination." Is there a third?**

Yes, and both of yours mishandle the cell that is frequently cheapest: a stronger model at lower effort. Fixing the model at default effort and then tuning effort never visits that cell. A full factorial sweep of models and effort levels does find it, but only by paying for every cell, most of them in the expensive corner.

The third recipe is a staircase walk. Treat model × effort as one surface, with tiers on one axis and effort on the other, and trace the boundary of the cells that clear your quality floor. It needs an eval to measure quality.